**Q: My company has a seat-based Claude Enterprise plan and I've got a standard seat. A colleague with a premium seat uses Fable all day. Can I do the same?**

That depends on a setting your organization controls. For standard seats on seat-based Enterprise plans, Claude Fable models (Fable 5.2, 5.1, and 5) fall outside the plan's usage limits. You can use them only if your organization has enabled usage credits, which pay for usage beyond what the plan includes. With credits enabled, Fable runs on them pay-as-you-go from the start.

Your colleague's situation differs because premium seats include Fable models, up to 50% of weekly usage limits at no extra cost. If credits aren't enabled for your organization, that has to change before your standard seat can use Fable.